**Mod features added in Claude Code 2.1.337**

Mods in Claude Code received several interface additions in version 2.1.337, released December 4, 2026. `overflowY="scroll"` became available for a mod's pane. `ui.key` accepted unbound chords. A running `Progress` showed a spinner, and file paths in a mod's Markdown became clickable. The release also added picture cards: in the terminal, a `Button` could hold `Box` and `Image` elements as one control.